Wen is building a chat notification that says "this setting went from X to Y" whenever someone edits a connected tool's automatic sign-in in Claude. Her first version stores yesterday's values in a database to compare against.

For six settings that store is unnecessary. The `mcp_server_managed_auth_updated` activity in the Compliance API (`GET /v1/compliance/activities`) describes an MCP server's enterprise managed authorization (auto-connect) settings on both sides of a change. Fields without a "previous_" prefix show the state afterwards and are null when the server is left with no managed authorization settings. These fields show the state before:

- `previous_allowed_scopes`
- `previous_authorization_server_issuer`
- `previous_built_in_roles_included`
- `previous_individual_auth_enabled`
- `previous_managed_auth_enabled`
- `previous_partner_tenant_id`

They are null when the server had no settings earlier, which is always the case for a newly added server.